**Self-hosted sandboxes: model support**

Self-hosted sandboxes, the beta Claude Managed Agents feature that executes tool calls on your own infrastructure, work with every Claude model available in Managed Agents. The supported list includes `claude-opus-5-6`, `claude-sonnet-5-6`, and `claude-haiku-5-5`, among others. Model selection is a setting of the agent. The self-hosted environment, which is the queue that your worker process serves, is not where a model gets configured.